Engineering director Sofia Lindqvist had made up her mind: her teams' demand for Claude swung widely from month to month, and she wanted to pay for what they consumed instead of managing capped seats. She wanted to know how to start the change.

Her company was on an older seat-based Claude Enterprise plan, with Standard and Premium seats listed under Organization settings > Members. The route to the current usage-based billing model goes through people: an organization in this position reaches out to its Anthropic Contact or to Anthropic's Sales team at claude.com/contact-sales. Until the migration happens, the existing seat types, usage limits, and usage credit options stay as they are. On the usage-based model, the seat fee covers access only and usage is billed at standard API rates. The seat-based model cannot continue past the next contract renewal in any case.